A DeFi operations specialist deposits into a liquidity pool, asks Claude for a diagram, and finds a generic phrase on one arrow where she expected the pool token's long name.

That substitution follows a rule in the `tres-tx-story` skill of the TRES Finance plugin for Claude Code. Each arrow label combines a token amount and a symbol, and the symbol is treated by length and form. A symbol of 6 characters or fewer, such as ETH, USDC, DAI or CRV, is used as-is. A symbol of 7–10 characters is used as-is only if the full label fits. A symbol is replaced with `"LP tokens"` if it is longer than 10 characters, contains `+`, or is a compound LP token. Any one of those three conditions is enough to cause the replacement she saw.